A birdwatching app has Claude run a Python script that downloads recent sightings over HTTP. Before sharing it, the developer must choose a wait limit and a retry count, and wants to record why.

The script ships inside an Agent Skill, a package of instructions and optional executable files for Claude. Configuration values in Skill scripts should be self-documenting, with the reasoning in comments beside each constant:

```python
# HTTP requests typically complete within 30 seconds
# Longer timeout accounts for slow connections
REQUEST_TIMEOUT = 30

# Three retries balances reliability versus speed
# Most intermittent failures resolve by the second retry
MAX_RETRIES = 3
```

`REQUEST_TIMEOUT = 30` is tied to typical request duration and to slow connections. `MAX_RETRIES = 3` is tied to the trade-off between reliability and speed. Bare values such as `TIMEOUT = 47` are the pattern to avoid, because an author who can't justify a number leaves Claude no clear way to determine it.